# Worked example: reporting the cost of a model switch in Claude Code

A developer wants to see a cost estimate whenever a Claude Code session moves to an Opus model, without the hook making a decision. A `PreModelSwitch` hook (Claude Code v2.1.251 or later) runs before a requested switch and receives five fields for this purpose: `context_tokens`, `prompt_cache_warm`, `cache_ttl`, `estimated_cache_write_usd`, and `pricing`. Claude Code shows the user any `systemMessage` the hook returns, whatever the decision, so the hook only prints that field and exits 0. This macOS/Linux command builds it with `jq`:

```json
{
  "hooks": {
    "PreModelSwitch": [
      {
        "matcher": ".*opus.*",
        "hooks": [
          {
            "type": "command",
            "command": "jq -c '{systemMessage: \"Re-sends \\(.context_tokens) tokens, about \\(.estimated_cache_write_usd) USD at \\(.pricing) pricing\"}'"
          }
        ]
      }
    ]
  }
}
```

Suppose `/model opus` runs in a Sonnet 5 session and the input carries `context_tokens` of 182340, `prompt_cache_warm` of `true`, `cache_ttl` of `"5m"`, `estimated_cache_write_usd` of 1.1396, and `pricing` of `"catalog"`. The message reports 182340 tokens and about 1.1396 USD.

The token count is what the next request re-sends as its prompt. It adds up the input, cache read, cache creation, and output tokens of the main conversation's last response, and it is `0` before any response exists. A `true` in `prompt_cache_warm` means the current model's prompt cache is likely still warm and the switch gives it up. `cache_ttl` is the main conversation's cache lifetime at that moment, `"5m"` or `"1h"`.

The dollar figure prices writing those tokens to the new model's cache at the `cache_ttl` rate and leaves out the next response. It remains an estimate, since the server may not need to re-cache the whole context. Here `"catalog"` means list price; `"configured"` would mean the organization's own rates, and `"default"` an assumed rate for a model with no known price.